**Briefing: what Claude Code 2.1.348 changed for `claude -p`**

Claude Code is Anthropic's agentic coding tool for the terminal. Version 2.1.348 changed five things about runs started with `claude -p`.

**A damaged config file.** With `CLAUDE_CODE_RESTORE_CONFIG_FROM_BACKUP` set, a `claude -p` run that finds `~/.claude.json` damaged restores it from the newest good backup. Without the setting, the run exits.

**Managed hooks that fail.** A run can continue even though a managed hook couldn't run, timed out or returned invalid JSON. Since 2.1.348, that case prints a warning on stderr. On Windows the warning shows only with text output in a terminal.

**A change of account.** When a chat that belongs to a Claude plan would continue on a Console API key, `claude -p` now stops first. Either of two flags lets it go on: `--fork-session` or `--allow-account-switch`. VS Code stops in the same situation, and `/fork` is the way forward there.

**Piped arguments.** Skills and commands can contain `!` shell lines. In `claude -p` and piped runs, such a line is left for Claude to run when it uses piped arguments that amount to more than one plain word. Anthropic's changelog advises passing arguments you trust in the prompt instead.

**Programs called through `xargs`.** A permission rule may allow a program without allowing it through `xargs`. Claude used to give up at that point. In 2.1.348 it runs the program directly, both in `claude -p` and in `dontAsk` mode.